**Knowing when a subagent is done in the Claude Agent SDK**

An agent built with the Claude Agent SDK can delegate a task to a subagent, and your application may want to react once that delegated work ends, for instance by writing a log line that summarizes the completion. Hooks, which are callbacks the SDK calls on agent events, cover this need. The event to choose is `SubagentStop`. In TypeScript, the registration looks like this, where `subagentTracker` is a callback you define:

```typescript
const options = {
  hooks: {
    SubagentStop: [{ hooks: [subagentTracker] }]
  }
};
```